Aisha maintains the backend of a tutoring app. Her home-made wrapper for adding, reading, changing and removing per-person records on Claude Platform has grown to five functions full of URL strings, and she would like to retire it.

The Anthropic Python SDK exposes those operations in beta as `client.beta.user_profiles`. Three of the methods return a `BetaUserProfile`: `create(**params)` (POST /v1/user_profiles), `retrieve(user_profile_id)` (GET /v1/user_profiles/{user_profile_id}) and `update(user_profile_id, **params)` (POST /v1/user_profiles/{user_profile_id}). Updates therefore use POST.

The other two have their own return types. `list(**params)` calls GET /v1/user_profiles and returns a `SyncPageCursor[BetaUserProfile]`. `delete(user_profile_id)` calls DELETE /v1/user_profiles/{user_profile_id} and returns a `BetaDeletedUserProfile`.

```python
# client: Anthropic Python SDK client
profile = client.beta.user_profiles.create(**create_params)
profile = client.beta.user_profiles.retrieve(user_profile_id)
profile = client.beta.user_profiles.update(user_profile_id, **update_params)
page = client.beta.user_profiles.list(**list_params)
deleted = client.beta.user_profiles.delete(user_profile_id)
```